**Q: What actually makes Claude's impact at an investment firm grow?**

Anthropic's guide "The AI Investment Firm" describes a chain with two links, based on the deployments that Anthropic sees. Impact grows as the work that Claude can do becomes more complex. That complexity, in turn, grows with the access and the trust that the firm has extended to Claude. Read from the other end, a firm that grants Claude more access and more trust enables more complex work, and more complex work brings more impact. This is Anthropic's own observation from the deployments it sees. The guide pairs it with a maturity model that makes the progression visible for a firm.